**Worked example: checking a mixed data estate against the Oracle AI Data Platform Workbench Spark Connectors plugin**

Suppose a data engineer works in Oracle AI Data Platform Workbench and uses Claude Code. She needs Spark access to five systems: Fusion BICC, Essbase 21c, OCI Streaming, Snowflake and AWS S3. She compares them with the marketplace listing for Oracle AI Data Platform Workbench Spark Connectors, a plugin made of Spark connector skills.

**Step 1: the main list.** After the Autonomous Database family, the description names ExaCS, Fusion ERP REST, Fusion BICC, EPM Cloud Planning, Essbase 21c, OCI Streaming (Kafka), OCI Object Storage and Apache Iceberg. Three of her systems are here: Fusion BICC, Essbase 21c and OCI Streaming.

**Step 2: the external list.** The description then adds what it calls external systems, namely PostgreSQL, MySQL/HeatWave, SQL Server, Snowflake, Azure ADLS Gen2, AWS S3, generic REST, custom JDBC and Excel. Her remaining two, Snowflake and AWS S3, fall in this group. All five of her systems are named.

**Step 3: the testing claim.** The listing states that the plugin was live-validated on the workbench `tpcds` cluster, which was running Spark 3.5.0. Of 21 test rows, 17 are reported as PASS and the other 4 as ship-as-is.

**What she can write down.** Each of her five sources is listed as covered, and the reported validation applies to the `tpcds` cluster on Spark 3.5.0. The result is given as totals, so it does not tell her which outcome, PASS or ship-as-is, belongs to any particular connector.